With a free lunch hour and no budget approved, a high school history teacher wants to try having web articles cleaned up for reading in Claude. Her question is what getting started costs in money and time. Lyrenth, the Claude marketplace plugin that turns a public URL into clean Markdown with navigation and boilerplate stripped, offers a free API key, the credential that identifies her to the service. The signup address is https://lyrenth.com/signup, and Lyrenth's listing says getting the key takes about a minute. The plugin itself has an "Add to Claude" link on its marketplace page. Lyrenth tracks use through credits and plan tiers, and its `check_usage` tool shows the plan tier, credits used, credits remaining and reset date.